**Q: Will `--transform 'content.0.text'` give me everything that the agent said in a session?**

It gives you the text of each message's first content block only, so any later blocks stay out of the output. Within that limit, this `ant` CLI command prints a Claude Managed Agents conversation as plain text:

```bash
ant beta:sessions:events list \
  --session-id session_01JZCh78XvmxJjiXVy3oSi7K \
  --type user.message \
  --type agent.message \
  --transform 'content.0.text' \
  --raw-output \
  --format auto
```

Each `--type` names an event type to list, `--raw-output` drops the quotes, and `--format auto` prints the results in place of the interactive explorer. You see the user's message, then the agent's reply. Run it once the agent has replied.